**My days are packed, and I'd hate to be handed a call time when I'm already with a client. Am I right that the lead-triage skill is told to look at my calendar before it suggests anything?**

Yes. The lead-triage skill in Anthropic's Small Business plugin tells Claude to fetch your Calendar for the next two business days before proposing any slot. It should offer only windows with no existing events, allowing a ±15-minute buffer. If no free window exists, Claude is to say so and offer to look further out. The skill's reasoning is that proposing a time the owner is already booked erodes trust immediately. Its bad example has Claude suggesting "Tuesday 2–2:30 PM" without checking Calendar, when the owner already has a client call in that slot.